**Targeting styles in browser use**

Targeting styles in Claude's browser use tool (`browser_toolset_20260801`) come in two kinds: element references from `read_page` or `find`, and viewport pixel coordinates. Supported models such as `claude-sonnet-5-6` switch between them depending on what a page exposes, and both your prompt and your application's tool results steer that choice. Prefer references when the accessibility tree is usable: they hold up through layout shifts and reflows and reach controls that are hard to click with a pointer. Coordinates cover whatever the tree leaves undescribed.